Before a budget meeting, a finance analyst is asked to find published numbers on what an AI writing platform has done for marketing teams. He needs figures he can cite, along with who reported them. Anthropic's Claude Platform case study on Copy.ai, a go-to-market AI platform that uses Claude to help marketing teams generate content, lists four results. It reported a 4x increase in content output and a 75% reduction in content creation costs. It also reported that 40% of content generation was powered by Claude, and that brand voice consistency across content had improved. The first three are numbers, while the fourth is given without a measurement. In his notes the analyst can attribute all four to Anthropic's case study on Copy.ai.